Answering a Safety Case falls to the customer alone when they hold their own Enterprise Frontier Safeguards (EFS) bucket on Claude Platform. The company that serves them can't respond on their behalf. The customer's answer is a response file, and on Google Cloud Storage it goes in the customer's own folders. A customer who needs more time tells the company, and must do so before the 7-day response period ends.